An architecture firm's document portal stores project files through the Claude Files API. One background worker uploads new drawings, another lists files constantly to refresh a sidebar, and a third deletes old drafts. Each worker has its own throttle, yet uploads are rate-limited whenever the sidebar is busy.

Files API requests fall under one per-organization limit that is shared across upload, list, retrieve, download, and delete operations. Frequent list calls use up the same allowance that uploads need, so three independent throttles can exceed it together. The portal should route every Files API call through a single shared limiter and refresh the sidebar less often.

This limit is separate from the Messages API rate limits. Spare Messages API capacity doesn't give the workers more file operations, and file operations don't consume Messages API limits. The current value is published under Files API rate limits.